Research into what pK–12 educators need from AI, what worries them about it and what they hope it can do informed a course that Anthropic and Teach For America built together. Teach For America supplied knowledge about AI in pK–12 education, and Anthropic provided technical and practical content. Their joint work is available on Claude Academy under the name "AI Fluency for pK–12 educators."